Anthropic's Detection Platform Engineering team was experimenting with having CLUE (Claude Looks Up Evidence), its detection and response platform, run multiple investigation strategies in parallel and comparing the results. Anthropic described this experiment as part of embracing non-determinism, the view that one alert may be investigated in different ways and that a second path sometimes finds something the first missed.